To keep anyone from running into a surprise cutoff, admins can let individual users view their progress against spend limits along with breakdowns by cost, product and model. A user can also follow personal trends over time: which skills, models and products get the most use, and what that activity amounts to in spend. Anthropic described this user-level usage visibility for Claude Enterprise on July 2, 2026.